A 400 error that rejects a structured outputs schema on the Claude API is fixed by editing the schema. Remove the features that structured outputs doesn't support, along with any nonstandard keyword that the error names. Most SDK helpers can also transform a schema that uses unsupported constraints.